**A stalled `status.last_checked_at`**

`status.last_checked_at` gives the time of the latest Anthropic daily check that reached a result for a customer-owned storage bucket. The Claude Admin API returns it with the bucket (beta header `efs-2026-10-01`). When checks reach no result, this timestamp stops moving and `status.healthy` is unchanged. You might miss both `external_storage.failed` and `external_storage.recovered` organization webhook events (beta) until a check reaches a result. A removed or changed IAM role can cause this, so check the roles that give Anthropic access.